**Our support tool lists Claude Managed Agents sessions, and its Back button refetches everything from page one. Any cleaner approach?**

Use the backward cursor. On June 30, 2026, listing sessions in Claude Managed Agents gained backward pagination: responses from `GET /v1/sessions` began returning a `prev_page` cursor alongside `next_page`. A cursor is a value from the response that you hand back to move through the list. To return to the previous page, send the `prev_page` value as the `page` parameter:

```
GET /v1/sessions?page=<prev_page value>
```

Note that the request parameter is named `page`, while `prev_page` is the name of the response field. Your Back button can store `prev_page` from the current response and make that one request when clicked.